A help desk technician sets up a new laptop for a sales director and opens Claude for PowerPoint on it for the first time. A deck tagged as restricted is open, and Claude responds to a request about it, although the director's old laptop refused the same deck.

Sensitivity label blocking, an Enterprise plan feature, depends on the add-in loading the organization's list of blocked Microsoft Purview labels. If Claude for Excel, PowerPoint, Word, or Outlook cannot load that list, for example on first opening on a device, Claude may read and work with blocked content until the list loads. In Excel, PowerPoint, and Word, a device that already knows the organization blocks labels behaves differently: a failed load shows "Can't check your organization's policy." On new machines, the technician can open the add-in in an unblocked document first.